A DevOps engineer keeps Claude Code from spawning helpers with a `PreToolUse` hook that blocks every `Agent` call. Now, when she asks Claude to read a release notes URL, no page comes back, even though the domain is on her allow list.

Her hook is the cause. Claude reads pages through the built-in `web-fetch` subagent (available with a claude.ai sign-in on v2.1.287 or later) and starts it with the `Agent` tool. Blocking that tool means the page isn't fetched.

The fix is to turn the subagent off, which suits any setup that depends on Claude calling WebFetch itself. She adds this to a settings file:

```json
{
  "permissions": {
    "deny": ["Agent(web-fetch)"]
  }
}
```

If her organization sets `allowManagedPermissionRulesOnly`, Claude Code ignores this rule in her own files, and an administrator has to add it to managed settings.